**Designing the warehouse table**

A data engineer at an insurance firm is told to load Claude spending caps into the company warehouse each morning. Before writing the loader, she needs to know which columns to create.

The data comes from List Effective Spend Limits, `GET /v1/organizations/spend_limits/effective` in the Claude API, which works for Claude Enterprise organizations and not for Claude Console organizations. Its response has two top-level fields: `data`, an array of SpendSummary objects, and `next_page`, the pagination cursor.

A SpendSummary is one row of the report and has nine fields:

- `actor`
- `amount`
- `auto_raise`
- `currency`
- `period`
- `period_to_date_spend`
- `scope`
- `source`
- `spend_limit_id`

Her schema should let `amount` and `auto_raise` be null. The fields `actor`, `scope` and `source` are objects with their own `type`, so they need nested or flattened columns.